A novelist reads his assistant's long replies on his phone while commuting. He wants them in shorter pieces that break between paragraphs instead of mid-sentence.

In the iMessage channel plugin for Claude Code, `/imessage:access set <key> <value>` sets one of three config keys: `textChunkLimit`, `chunkMode` or `mentionPatterns`. The first two are the ones he needs.

`textChunkLimit` is the split threshold and defaults to 10000. iMessage has no length cap, so the splitting exists for readability. `chunkMode` chooses the strategy: `length` cuts exactly at the limit, while `newline` prefers paragraph boundaries. The novelist lowers the threshold and picks `newline`:

```
/imessage:access set textChunkLimit 5000
/imessage:access set chunkMode newline
```

The third key, `mentionPatterns`, holds the regular expressions that count as a mention in group chats and has no part in splitting.